**What did Spotify find Claude especially good at in a big repository?**

Learning from the surrounding code, according to Niklas Gustavsson, Chief Architect and VP of Engineering at Spotify. Boris Cherny asked him in an Office Hours interview whether a monorepo, one very large repository holding many projects, is a better fit for Claude. Gustavsson answered that one of the things Spotify found is "how good Claude is at looking at other code in the repository" to get inspiration for the problem being solved. He was describing Spotify's experience with Claude Code in fairly large repositories, including a backend of more than 20 million lines of code, and he did not tie the observation to a model version.